**Q: My company's policy doesn't seem to be loading in Claude Code, and the gateway returned a 403. Should I just sign in again?**

Diagnose it first. Claude Code 2.1.261 (September 4, 2026) added an "Organization policy" line to both `/status` and `claude doctor`. That line says why your organization's policy could not be loaded, for example a proxy that isn't passing the endpoint through.

As for signing in again, that was the older advice. The same release changed the message for a Claude apps gateway 403 on the managed settings load, whether at startup or after `/login`. It now says that Claude Code may not be enabled for the organization, and it no longer advises a new sign-in.